**We're an AWS shop. Can Claude follow a JSON schema there?**

*Prototype runs against the Claude API directly. Production will be somewhere on AWS, exact route undecided. Will we lose schema-following responses when we move?*

You won't. The feature is called structured outputs: you send a JSON schema with the request, and Claude's response follows it. It is stable on the Claude API, where your prototype runs, and on these AWS routes:

- Claude Platform on AWS
- Amazon Bedrock
- Amazon Bedrock (bedrock-runtime)

All three carry the same stable status as the Claude API, so availability of structured outputs doesn't need to decide among them. Pair it with a supported model, such as `claude-opus-5-6`.